An income statement of 40-50 line items, a revenue-by-product table of 20-30 rows and a revenue-by-geography table of 15-20 rows are the three required tables with set sizes in an initiation report. Claude also has to include a comparable companies table that has a statistical summary, a DCF assumptions table, a scenario comparison table and the financial summary on Page 1, then 5-13 more tables. The initiating-coverage skill in Anthropic's anthropics/financial-services repository lists all of these as mandatory in its report quality checklist.